**Q:** So in the math-olympiad skill's LaTeX template the final answer shows up at the top of the solution instead of being revealed at the end?

**A:** Correct. In the template from the math-olympiad plugin (Anthropic's claude-plugins-official repository), the Solution section opens with a theorem stating the full result, including a yes/no answer or specific value, so the reader isn't kept in suspense. Before it, a Problem section restates the problem exactly, with no paraphrase. Lemmas that are reused or structurally load-bearing come before the main proof. The proof then runs in bold named steps and ends with a Conclusion step of one or two sentences. In outline:

```latex
\section*{Problem}

\section*{Solution}

\begin{theorem}
\end{theorem}

\begin{proof}[Proof of Theorem]
\textbf{Step 2: [Name].}

\textbf{Step $n$: Conclusion.}
\end{proof}
```